Errors on a second attempt can be good news in the beta Claude Tag API for Claude Enterprise organizations. Resend an add for a domain entry and get `domain_already_exists`, or for a credential and get `credential_already_exists`, and the first try was stored. Resend a `DELETE` and get `404`, and the resource is gone, unless it's a credential whose ID changed. A failed setup request carries no error code, yet the channel might be set up already. All of this follows a `503`, which never states whether the change was saved.